Anthropic's build-connector skill, in the Small Business plugin, warns Claude against accepting an unbounded request such as "connect my ERP" (an enterprise resource planning system). Such a request has no definition of done, so it turns into a project, stalls, and leaves the owner concluding that the whole capability doesn't work. Claude is instead told to ask what the owner would do with the connection first and to begin with one endpoint that unblocks one thing.